**Fetching an eligibility list version from the command line**

To read one version of the organizations that Anthropic has determined meet a policy's definition, an approved platform can set `ELIGIBILITY_LIST_ID` and `ANTHROPIC_API_KEY` in its shell and run:

```bash
curl https://api.anthropic.com/v1/user_profiles/eligibility_lists/$ELIGIBILITY_LIST_ID \
    -H 'anthropic-version: 2026-10-21' \
    -H 'anthropic-beta: platform-efs-attestation-2026-11-05' \
    -H "Authorization: Bearer $ANTHROPIC_API_KEY"
```

Three headers travel with the request: the API version, the beta value, and `Authorization` with the key. Platforms without Anthropic's approval cannot make this call. The command invokes the Claude API's beta Get Eligibility List endpoint.